The `enabled` field of a `BetaConnector` object, the Claude API's record of a remote MCP server an organization has added, is tied to the object's `tool_policies` list. It is false exactly when `tool_policies` has a `*` entry of `blocked`, and true in every other case. `BetaConnector` objects come from the beta Connectors API, including the Get Connector endpoint. That API is for Claude Enterprise organizations only, not Claude Platform (Claude Console) organizations or ones with HIPAA readiness enabled.